`Origin` is a header that browsers add to requests and that server-side HTTP clients normally omit. The Claude API applies two rules only to requests that include it. The first is the requirement to send `anthropic-dangerous-direct-browser-access: true`. The second is the block that some organization and workspace settings place on browser requests. A request with no `Origin` header falls under neither rule.